**Q: Do the people who test Claude models early feel Anthropic does anything with their feedback?**

Paulo Arruda, a Staff Engineer at Shopify, said that it does. He took part in early access for Claude Opus 4.6, testing the model before its public launch, and Anthropic quoted him in its February 9, 2026 article: "We're not just passive testers — we're partners in development. When we identify issues or patterns, Anthropic listens and iterates." Arruda also said that testers get to shape the future of the tools Shopify's engineering organization will use. Anthropic stated in the same article that early testers directly inform which version of the model it ultimately ships.